A help desk lead named Ruben is cleaning up after a contractor who retired an old company login for Claude. His question is whether the directory sync was removed along with it, and the contractor has already left.

The Compliance API activity feed for Claude answers this with `org_idp_connection_deleted`. That activity records that an identity provider connection was removed from the parent organization, along with the settings that referenced it.

```
GET /v1/compliance/activities?activity_types[]=org_idp_connection_deleted
```

Ruben reads three fields. `idp_connection_id` identifies the deleted connection, for example "idpc_01Ab...". `display_name` is the connection's name at the time of deletion. `directory_removed` is a boolean that says whether a directory sync connection was removed with it. If `directory_removed` is `true`, he knows the deletion took out the directory sync connection as well as the identity provider connection.